The team behind a school-timetabling product has just tightened the policy on the secret manager that its self-hosted Claude Managed Agents server uses. Their habit is to boot the server, add a dummy credential and see whether anything breaks.

The `cma-server validate-store` command replaces that routine. Without starting the server, it creates, reads and deletes a test secret under the prefix, the name prefix reserved for the server in its `secret_store` settings. On a host it runs like this, with the server's environment:

```bash
./cma-server validate-store -config /etc/cma-server/config.yaml
```

A passing run ends with a line that says `pass` and exits with code `0`.

The check belongs before the server's first start and after any policy change, so the team should run it now. A deployment on Azure Key Vault should run it against its key vault before relying on that vault.